When many teams keep adding to one shared agent, that agent needs a few habits to stay good. Three moments call for running through them: after the first subagent has been folded into the main agent as a skill and tools, whenever the plan is finished, and whenever the model changes. Anthropic collects these habits in Step 5, titled Upkeep, of the skill in its single-agent-loop-kit repository, in the file `skill/steps/05-upkeep.md`.